**I await `next(e)` at the top of my `prompt.submit` hook, inspect things, then return a drop. The prompt gets sent anyway and I see "a drop after its next() was answered". Bug?**

No, the order is the problem. In a Claude Code mod, `next(e)` passes the prompt down the handler chain, and once it has let the prompt through, returning `{ drop: 'the reason' }` can't recall it. The prompt still goes through, and your hook fails with a message that includes `a drop after its next() was answered`. Make the decision first, and call `next` only on the path where you allow the prompt:

```javascript
on('prompt.submit', async ($, e, next) => {
  if (e.text.includes('drop table')) return { drop: 'Not in this project' }
  return next(e)
})
```